To label a support ticket in a predictable way, Claude is told what text to read, what job it is doing, how to lay out its answer, which labels are permitted and what a finished answer looks like. Each need has a matching part in the prompt: `<request>` tags hold the ticket, a role statement casts Claude as a classification system, format instructions shape the output, a list names the valid intents, and few-shot examples demonstrate results. These are the five key components of Anthropic's example ticket routing prompt.